**`name` as the key for redefining a tool mid-conversation**

`name` determines whether a by-value tool definition replaces an earlier one in the Claude Messages API beta behind `inline-tools-2026-09-15`. A `tool_definition` that reuses a tool's name with different content takes over from its position in `messages` onward, which is how a schema is updated or a server tool moves to a newer version. One that matches the earlier definition exactly changes nothing, so resending on a retry is safe. Reusing a name that belongs to a different type of tool is rejected with a 400 error.